Omar, a Slack and IT administrator, is retiring an old internal proxy that Claude used to call. After disconnecting it, he looks for a button to cancel the tokens already issued, or an address where the proxy could ask whether a token is still good.

Neither exists for Claude Tag's Federated agent access. Its identity tokens can't be revoked before they expire, and there is no revocation list or introspection endpoint.

Removing the gateway in the console does take effect at once on Claude's side, and Claude stops using that gateway immediately. A token issued before the removal stays valid until it expires, which happens within 10 minutes because `exp` is set 600 seconds after the issue time. Omar should count on that window of up to 10 minutes after he removes the gateway.